List Workspace Rate Limits and Set Workspace Rate Limits are beta Organization endpoints in the Claude API that work at the level of one workspace. The first lists that workspace's rate limits. The second sets or clears rate-limit overrides for a single rate-limit group in the workspace, and its path includes a `rate_limit_id`.

```
GET  /v1/organizations/workspaces/{workspace_id}/rate_limits
POST /v1/organizations/workspaces/{workspace_id}/rate_limits/{rate_limit_id}
```